# Worked example: a staged move from Okta to Microsoft Entra in Claude

Northwind Traders, a fictional parent organization enrolled in Claude's centralized management, signs in through Okta and wants to move to Microsoft Entra. Multiple identity providers, in beta on Enterprise plans and Claude Platform, allow a staged migration: connect the new provider beside the old one, move each domain when it's ready, then delete the old provider.

**Connecting Entra.** After adding the provider, a parent admin opens it, selects "Configure SSO", and connects a SAML or OIDC single sign-on (SSO) application in the setup portal. Northwind uses directory sync, so the admin also selects "Set up directory sync" and connects SCIM there. Child organization admins map Entra's groups to roles.

**Moving a domain.** On the **Domains** page, the admin verifies the domain if needed, selects the pencil icon under **SSO sign-in at**, clears Okta, selects Entra, and selects "Save". The switch applies to every user on that domain at once, so each domain moves only when ready.

**Deleting Okta.** Deletion removes Okta's domain routing and group-to-role mappings and disconnects its directory. People who were members only through Okta's directory are removed at the next sync of a remaining directory, here Entra's.

The order matters. Entra has SSO connected, so Okta isn't the last provider with SSO, and Okta's domains keep their Require SSO settings after deletion. Had the admin deleted Okta while a domain requiring SSO had no other provider with SSO set up, that domain's users couldn't sign in until it was routed to Entra.

Entra is now the parent organization's only identity provider. It can't be deleted, although its SSO or directory sync can be turned off.